**Q: How is Anthropic's AI-native SDLC playbook organized, and where should a team begin?**

Its core is a set of modular "plays," grouped into six non-linear stages of the software development lifecycle (SDLC): Plan, Design, Build, Test, Deploy and Maintain. Each play covers what changes, getting started, concrete implementation steps, governance considerations and how to measure whether it worked. Organizations may transform different stages at different times based on their needs. Every play names its dependencies under "Prerequisites," and a dependency graph gives the order of adoption, which is not the same as the stage order. A team can start with any play that depends on no other. For the remaining plays, the ones they depend on should be adopted first.